Could a Rust service call the Claude API without holding an API key? As of December 16, 2026, it could, by authenticating through Workload Identity Federation or an `ant` CLI profile. The library that offered this choice was the Rust SDK, launched in public beta on that date. Besides authentication, it supplied OpenTelemetry tracing, pagination, retries, structured outputs, streaming, and typed requests and responses. API keys remained a supported credential too, and breaking changes were possible in minor releases before version 1.0.